A request in Claude Code that matches a tool on a connected Model Context Protocol (MCP) server can lead Claude to use that tool automatically. In one example, a custom server offering document conversion was connected, and Claude was asked to turn a document file into markdown format. Markdown came back for `mcp_docs.docx`, and the tool that Claude Code called to produce it was `document_path_to_markdown`.